Marisol manages operations at an insurance brokerage. A developer has proposed giving their AI agent a defined path to follow, and she worries this will reduce it to a script that can no longer think for itself.

Anthropic's March 2026 article "Common workflow patterns for AI agents—and when to use them" separates two ideas. A fully autonomous agent decides everything: which tools to use, what order to execute tasks, and when to stop. A workflow provides structure instead. It establishes the overall flow, defines checkpoints, and sets boundaries for how agents operate at each step, while still allowing dynamic behavior within those boundaries.

Anthropic's position is that workflows "don't replace agent autonomy; they shape where and how agents apply it." Each step in the developer's design can still use the agent's reasoning and tools, while the overall orchestration follows the defined path.